**Reviewing the outbound gateway's values before Helm runs**

A weather-data reseller's deploy script always passes `--reuse-values`, and its network settings list both IPv4 and IPv6 internal ranges. Its sandboxes use the egress gateway of self-hosted Claude Managed Agents on Kubernetes, and the upgrade from 0.17.0 to 0.20.0 is next.

For upgrades from 0.17.0 or earlier, the gateway needs three things:

- **Memory:** Set `egress.gateway.resources.limits.memory` to `1Gi` if `--reuse-values` is passed or the sandbox values file has a lower limit. With less, the gateway can run out of memory and cut off the sandboxes.
- **Address list:** Delete IPv6 entries from `egress.gateway.internalCIDRs`, because the chart refuses them.
- **Reachability:** Check that the gateway reaches the Kubernetes API, DNS, and the server without that list.

The reseller's flag and IPv6 ranges mean all three apply.